Each group that receives Claude Code generates a job for the platform lead, who must configure its boundaries in Claude Code managed settings. For that reason a Claude Enterprise admin lists those groups separately when planning access. The rest of the planning goes group by group, marking which places to use Claude are available from the first day, which arrive later, and why. Together these notes make up the record of the surface-access decision.